Marcus hosts a history podcast and sells shirts to listeners. Before an anniversary episode he wants to run a discount, check that purchases are moving along, and learn which design people actually buy.

Beyond designing and ordering items, the Fourthwall plugin for Claude supports selling. Its Claude marketplace listing says users can sell their products online or run a campaign with Fourthwall, and it names three jobs that can be done without leaving the chat: managing promotions, tracking orders and seeing what's selling. Those match Marcus's three tasks. With the plugin added to Claude, he handles the anniversary promotion, follows the orders and checks which shirts sell, all from the conversation. One of the plugin's listed tools, `ecommerce_activate-promotion`, carries promotions in its name.